**Q: Product photos worked by ID on each Claude model I tried. Safe to conclude my PDFs and datasets will too?**

Not from that test alone. Images are the broad case: a stored image can be referenced by its `file_id`, the ID that the Claude Files API returns at upload, on all current Claude models.

The general rule is narrower. Referencing a `file_id` in a Messages API request is supported on the models that support the given file type. For PDFs, look up model support in the documentation on PDFs. For datasets and other file types that you use with the code execution tool, look it up in that tool's documentation. Confirm that your model appears there before you build on it.